**MedDRA coding in Anthropic's clinical trial protocol skill**

MedDRA, the Medical Dictionary for Regulatory Activities, is the dictionary that Anthropic's clinical trial protocol skill names for coding all adverse events. The protocol is expected to specify which MedDRA version it uses, and the skill gives 25.1 as an example. Each event is assigned a Lowest Level Term (LLT) and a Preferred Term (PT), and a System Organ Class (SOC) is assigned for analysis.